Sensitivity label blocking in Claude for Outlook does not check older Office attachments. On an email that is not itself blocked, `.doc`, `.xls`, and `.ppt` attachments are not examined for a Microsoft Purview label that the organization blocks. Attached PDFs and Office files in a current format are treated differently: Claude does not read them if they have a blocked label or a label it cannot read. Label blocking is an Enterprise plan feature that applies to sign-in with an account in the Claude organization.